A new hire already belongs to the Claude Platform organization as a developer but isn't yet in the team's workspace. An admin fixes this in the Claude Console by selecting the workspace, the person, and a workspace role such as Workspace Developer. Those choices are made from the Members page at `platform.claude.com/settings/members`, where the button that begins the process and the one that confirms it are both labeled **Add to workspace**.